A reaction graded as mild can still be serious. When a Grade 1 reaction requires hospitalization, it is a serious adverse event even though it holds the lowest severity grade in CTCAE v5.0. The clinical-trial-protocol skill in Anthropic's life-sciences GitHub repository uses this case to stress that an event's severity grade and its seriousness are not the same thing.